**One team ID across cost and activity data**

Matching a team's cost to its activity needs no ID translation, because the legacy Claude Enterprise per-user cost report spells RBAC group IDs exactly as the activity resources do, in the tagged `rbac_group_...` form. An ID read from one response can be sent straight back in the `rbac_group_ids[]` filter to narrow a later request. The response field of `/v1/organizations/analytics/user_cost_report` that holds it is `rbac_group_id`, which is filled in only if that dimension was requested through `group_by[]`.